**`s3_copy_error` and `mount_path_conflict_error`**

`s3_copy_error` and `mount_path_conflict_error` are two ways that copying an `s3_object` resource, a single S3 file, into a Claude Managed Agents sandbox on Amazon Bedrock (beta API) can fail. The copy fails with `s3_copy_error` if the session's tools cannot write to the resource's `mount_path`, so use a path they can write to, such as one under `/mnt/workspace`. It fails with `mount_path_conflict_error` if the path is on storage shared between sessions.